**Design note: syncing a list of cost codes into claude.ai**

Our finance system owns the cost codes, and claude.ai should match it. In Claude Enterprise, a project tag pairs a tag key (a category like `cost_code`) with a value (a code like `CC-4410`). Our `cost_code` key has `allow_any_value` set to `false`, so a code must be on the key's list before a project can carry it. The Admin API for project tags is in beta for eligible organizations (`ce-project-tags-2026-10-09`).

**Initial load.** The API adds a single value per request. For the first large batch, an organization owner imports a CSV file from the tags page in claude.ai (claude.ai/admin-settings/tags).

**Ongoing additions.** A Python job sends new codes one at a time, addressing the tag key by ID:

```python
client = anthropic.Anthropic()

for code in ["CC-4410", "CC-2075"]:
    tag_value = client.beta.organization.apps.project_tag_keys.values.create(
        "tkey_011CApj74oBi3YEPAowfXi4W",
        value=code,
    )
    if tag_value.archived_at is not None:
        print(f"{tag_value.value} is archived")
```

**Retries.** The job needs no duplicate check. Repeating the request is safe, since a value already listed is returned as it stands.

**Archived codes.** Each reply is a `project_tag_value` object carrying `project_tag_key_id`, `value`, `created_at` and `archived_at`. A timestamp in `archived_at` means the value is archived, so the job flags it.

**Content of values.** All members of the organization can read tag key names and values. We send the codes and keep sensitive details out.